A forum moderation team tests its failure handling with the schema below. Seeing it accepted, one engineer proposes recursive schemas for nested comment trees, and another declares testing complete.

```json
{
  "type": "object",
  "properties": {
    "next": { "$ref": "#" }
  },
  "required": ["next"],
  "additionalProperties": false
}
```

Neither conclusion holds. Structured outputs on the Claude API don't support recursive schemas. The API accepts this self-referencing one, which exists to trigger `schema_enforcement_failed`, the schema-mismatch stop reason on models later than Claude 5.5, and it should serve that test alone.

Coverage is narrow as well. Streamed or not, the response's `content` is empty or contains only thinking. The test therefore exercises neither cut-short JSON nor strict tool calls, and passing it says nothing about those paths. Each run is billed like a normal request.